A podcast editor, Jamal, is helping to build an app that records Zoom webinars locally. At first it serves one host, but his studio later wants it to work for the other users on the account. He needs to know how the permission differs.

Zoom's classic OAuth scopes, which are named permissions for apps, include one form for each case. The reference in the partner-built Zoom plugin, part of Anthropic's knowledge-work-plugins repository, says that `webinar_token:read:local_recording` "allows an app to view a user's local recording webinar token information". It says that `webinar_token:read:admin:local_recording` "allows an app to view an account's users' local recording webinar token information".

Both scopes are associated with the same API, Get a webinar's join token for local recording. Jamal's single-host version matches the first scope, and the studio-wide version matches the admin one.